**Q: My trends slide is a wall of nested bullets and people's eyes glaze over. What should I actually type to make it more visual?**

Tell Claude for PowerPoint the layout you want and what belongs in each part. For a slide with four trends, this prompt works: "Convert the slide into a visual layout with four blocks, one per trend. Each block should have the trend name, the key metric or growth figure, and one sentence on why it matters." On an emerging trends slide, that request produced four evenly spaced content blocks in the template's color scheme and fonts. Each block showed the trend name as a subheading, the most important number, and a concise description, which turned the dense list into something an audience can scan.